**If I attach a long HTML page to a hillclimb case, does it get dumped straight into the report's layout?**

It stays contained. The hillclimb report (`report.html`, built from a schema v2 `state.json`) shows an attachment of kind `html` in a sandboxed, scrollable iframe. The other kinds each have their own display:

- `image` and `svg` render inline.
- `pdf` opens in the browser's native viewer, in a scrollable embed.
- `json`, `text` and `code` appear in a `<pre>` block.
- `file` (docx, pptx or anything else) and `url` appear as a download/open chip.

Every kind has a Hide/Show toggle, so a reviewer can collapse the page. A file referenced by path is inlined only when it is under 2 MB, and larger ones become a download chip.